**Allowed ranges on the tunnel proxy**

The allowed ranges of a Claude Enterprise MCP tunnel proxy are, by default, the RFC 1918 private ranges. A route whose server address lies outside the allowed ranges needs an entry in `upstream.allowed_ips`, and that entry should be the narrowest range that covers the address. Setting the list replaces the default entirely. The ranges used by your other servers therefore have to be written into it alongside the new one.